**After upgrading our Claude Code self-hosted runners to 2.1.345, I suspect a background hook is firing twice. Is that plausible? Our log alerts also went quiet.**

Yes, it is plausible. Claude Code 2.1.345 changed background hooks in the runner host's `settings.json` so that they run even if a project lists the same hook. A hook that appears in both places can therefore run twice, and the fix is to list it in only one.

That release also changed log lines that alerts may match. When a runner exits, look for `account workload drained`. The other two strings to look for are `RefreshToken call:` and `IssueSessionToken call:`. Compare your alert patterns with those three.